MAIA is a geospatial research engine for U.S. places that builds answers as maps and tables. Its Claude marketplace listing says that the data can include parcels, owners, zoning, buildings, contacts, businesses and points of interest, schools, roads and land use. Beyond those categories, MAIA's agent can find suitable public map layers and add them.